**Fields of `org_claude_code_managed_settings_profile_updated`**

An `org_claude_code_managed_settings_profile_updated` activity, returned by the Claude API's `GET /v1/compliance/activities` endpoint when a Claude Code managed-settings profile is updated, describes the profile with these fields:

- `profile_id` (string): the tagged ID of the updated profile, in the form `cmsp_...`.
- `previous_version` (number): the profile's version number immediately before the change.
- `current_version` (number): the profile's version number immediately after the change.
- `attestations` (optional): an array of objects.